Claude Opus 4.1 (`claude-opus-4-1-20250805`) is a retired model on the Claude API. Anthropic notified developers of its deprecation on June 5, 2026, and the retirement followed on August 5, 2026. Requests to a retired model fail, so applications that still name this ID need an update. The replacement that Anthropic recommends is `claude-opus-4-8`.